Monitoring code that flags a Claude Managed Agents session as out of budget when reported cost matches the cap can fire too soon. An exact spend of $9.996 is reported as $10.00 after rounding to the nearest cent, yet it remains under a $10.00 cap (`"1000"` cents), and the platform enforces on the exact value. Rounding moves `list_cost` by as much as half a cent up or down. The monitor should watch for `stop_reason: budget_reached`, or for a 400 in response to `user.message`.